The "creepy test" is the name that the pia-generation skill gives to one of its intake questions for product teams: "Would users be surprised this is happening?" The skill belongs to the privacy-legal plugin in Anthropic's claude-for-legal repository and drafts Privacy Impact Assessments. It qualifies the test as "not a legal standard but a useful one."